Version 0.26.0 of `@anthropic-ai/bedrock-sdk` was published on 2025-11-14. This release of Anthropic's TypeScript SDK for Amazon Bedrock added support for structured outputs, which was a beta feature at the time of the release. It was the only feature listed for 0.26.0, the version that followed 0.25.0 of 2025-09-17.